**The Daytona demo's orchestrator: install and run**

The orchestrator of the claude-quickstarts Daytona demo is the FastAPI app `daytona_webhook.py`, which starts a sandbox for each claimed session. It is installed, configured with five environment variables and run from the `daytona` directory:

```sh
pip install fastapi uvicorn daytona-sdk standardwebhooks 'anthropic>=2.0.0,<3'

export DAYTONA_API_KEY=... DAYTONA_API_URL=...
export ANTHROPIC_ENVIRONMENT_ID=env_... ANTHROPIC_ENVIRONMENT_KEY=sk-ant-oat...
export ANTHROPIC_WEBHOOK_SECRET=placeholder    # until you register the webhook

uvicorn daytona_webhook:app --host 0.0.0.0 --port 8080
```

The `standardwebhooks` package backs `client.beta.webhooks.unwrap()`, and only this host needs it.